**Q: No Skills section in Claude for me, and my friend's skills are all greyed out. What gives?**

Both symptoms can have the same cause. Skills in Claude need the code execution environment to function, and code execution may be disabled.

Where you fix it depends on the plan:

- **Free, Pro, Max, and Ultra:** go to Settings > Capabilities and enable Code execution and file creation, called Create and edit files in the updated Settings layout.
- **Team and Enterprise:** the setting is in Organization settings > Plugins & skills, in the "Policy" tab. It may be disabled at the organization level, so check with your organization's owner.

Once code execution is on, go back to your skills.